**The Billing role in the Claude Console**

Billing is one of six roles in the Claude Console. Someone with this role can manage billing details, view usage and cost data, use the playground, and view MCP tunnels. The role has one stated exclusion: it cannot access the Claude Code workspace in the organization.